`cold-call-prep`, in the Law Student plugin of Anthropic's claude-for-legal repository, does not predict jurisdiction-specific niche questions. If a professor has known hobby horses, meaning favorite topics, the student can capture them in the class notes in this file, and the skill can weight its questions accordingly:

```
~/.claude/plugins/config/claude-for-legal/law-student/CLAUDE.md
```

Without such notes, the skill works from general patterns.